**What is each stage of this jq command doing? It came up for checking the Idira SWA token that spiffe-helper writes for the Claude API.**

```bash
jq -rR 'split(".")[1] | gsub("-";"+") | gsub("_";"/") | @base64d | fromjson
 | {iss, sub, aud, lifetime: (.exp - .iat)}' "$ANTHROPIC_IDENTITY_TOKEN_FILE"
```

The file at `$ANTHROPIC_IDENTITY_TOKEN_FILE` holds a JWT-SVID, the short-lived token from Idira Secure Workload Access that Workload Identity Federation exchanges for an Anthropic access token.

`split(".")[1]` takes the payload segment. The two `gsub` calls convert base64url characters to standard base64. `@base64d` decodes the result, and `fromjson` parses it. The last stage keeps `iss`, `sub` and `aud`, and computes the lifetime as `exp` minus `iat`.

Run it where the workload runs. It lets you avoid web-based decoders, which must not receive this token because it is a live credential.